Claude Cowork uses reference data that the user supplies. When a foreign exchange (FX) rate sheet such as `fx-rates-mar-2026.xlsx` sits in the working folder, Cowork reads the month-end rate from that trusted file instead of using a number it looked up. In an intercompany reconciliation, that is the rate used to normalize balances to USD.